Daniel manages a chain of fitness studios and wants to know which class times lose the most members. The company's data is in Sigma, but he has never learned the database query language SQL, and the one analyst who knows it is booked for the week.

According to its Claude marketplace listing, the Sigma connector lets users perform detailed analysis using natural language and uncover insights without writing SQL. Natural language here means ordinary sentences, so Daniel can type something like "Which class times had the most cancellations this year?" into Claude. The connector lets him query his Sigma data directly from the Claude interface, and he can iterate on the question as he goes. He gets started by choosing "Add to Claude" on the Sigma listing.